**My image blocks set `"oversized_image": "error"`. I assumed counting tokens just measures things and would ignore that setting. Does it?**

It doesn't ignore it. When an embedded image block carries `"oversized_image": "error"`, Claude's token counting endpoint (`messages/count_tokens`) rejects it at count time in exactly the way the Messages API would reject it when creating a message.

So an image that the Messages API would refuse under this setting produces a rejection from the counting call too, rather than an `input_tokens` figure. Your counting code should handle that outcome. Embedded here means base64 data in the request, which is the form the counting endpoint needs, since it doesn't accept `url` or `file` image sources.